**Easier-to-confuse prompts for testing XML tags**

A prompt with easier-to-confuse parts, such as two versions of the same document, is the next thing to try when testing XML tags on Claude Platform. XML tags are angle-bracket labels that show Claude what each part of a prompt is. The harder prompt is worth trying when you have sent a prompt both with tags and without them and Claude didn't mix up any parts in either reply.